**Case Study: A Bank Executive Builds a Sales System on Spring.new**

*Setting.* Spring.new is a platform that turns natural language prompts into custom business applications, using Claude on Google Cloud's Vertex AI. The company began from a specific gap: AI models could produce functional code, but existing solutions still required technical expertise. CEO Amitay Gilboa holds that people who are not developers still have a lot to say about the tools they need, and that letting them make their imaginations a reality can unlock much potential for businesses.

*The user.* Anthropic's customer story on Spring.new describes an SVP of investor relations at a bank. He had never coded before.

*The project.* He wanted a competitive sales system for his 20 sales representatives, and he built it independently on the platform.

*The outcome.* He got 90% of the way to a finished system before he needed help, and the help he needed was minimal assistance with the final integrations.

*Gilboa's reading.* "This is a person that's the furthest away from technology in the organization," Gilboa said. "That's exactly the kind of impact that we want to have—to allow more people to have this form of creativity of building software."

*The wider pattern.* The story offers the banker as one notable example of business professionals who previously depended entirely on development teams. Organizations using Spring.new report that internal tool projects which once took a three-person team two months are now finished by business users in 1-2 hours.